During a team meeting at a marketing agency, an account director asks a simple question before the company adopts an AI tool: will the briefs people type in, and the drafts that come back, end up teaching the vendor's models?

Anthropic's Claude enterprise solutions page answers directly for enterprise customers: prompts, data and results are not used to train Anthropic's models by default. Its security and compliance answers repeat the point in terms of inputs and outputs, so the statement covers both what staff send to Claude and what Claude returns. The qualifier "by default" is part of Anthropic's wording, and the director should quote it in full. For further detail, Anthropic directs readers to its Trust Center, where its data practices can be reviewed.